At an onboarding session, a new hire asks Renée, who administers her company's Claude Team plan, whether the code he works on in Claude Code ends up teaching future models. She wants to give an accurate answer, including the exceptions.

Under an organization's Team or Enterprise terms, Anthropic does not use Claude Code users' code and conversations to train models. The exception is an organization that has chosen to provide its data for model improvement, for example through the Development Partner Program. So Renée's answer is no, provided her company has not made that choice.

She should add one more point. Feedback that a user sends with the `/feedback` command may be used by Anthropic to improve its products and services.